**Is there a point where Claude gives up calling a broken Inference hooks endpoint, or does it keep sending traffic no matter what?**

It stops. Inference hooks, the Claude Enterprise feature that asks your AI security server for an allow or deny verdict before Claude processes a request, includes a circuit breaker. Sustained webhook failures attributable to your server trip it, and a trip halts enforcement. Your server is no longer contacted, and your **Failure handling** choice is applied to every inspected request in place of a verdict. Check that setting before an outage happens: if **Block the request** is selected, users in your organization stay blocked until the breaker resets. In shadow mode, no error counts toward the breaker.